# How to move beta Skills code to Anthropic TypeScript SDK 0.122.0 or later

Version 0.122.0 of the Anthropic TypeScript SDK, dated 2026-08-27, aligned the beta Skills namespace with the generally available (GA) one. Code written against an earlier `client.beta.skills` needs four checks.

**1. Know which shape comes back.** From 0.122.0, `client.beta.skills` stopped sending the `skills-2025-10-02` header, and `client.beta.files` stopped sending `files-api-2025-04-14`. Both began returning what `client.skills` and `client.files` return, under type names that start with `Beta`. A raw HTTP request that still carries one of those headers keeps getting the beta shape.

**2. Replace response types.** `BetaSkill` became the Skill object returned by `client.beta.skills.create()`, `retrieve()` and `list()`, so it takes the place of `SkillCreateResponse`, `SkillRetrieveResponse` and `SkillListResponse`. If your code used `BetaSkill` for the `{type, skill_id, version}` entry in `BetaContainer.skills`, switch that use to `BetaContainerSkill`. Leave the request-side `BetaSkillParams` alone, since its name did not change.

**3. Rename fields.** Read `display_name` where you read `display_title`, and make the same change in `SkillCreateParams`. Read `latest_version_id` where you read `latest_version`. The `Version*Response` types gave way to `BetaSkillVersion` and `BetaDeletedSkillVersion`. Address a version by its `id`, which has the form `skver_…`, because the Unix-timestamp `version` field was removed.

**4. Review every delete call.** Before 0.122.0, `client.beta.skills.delete()` refused to run while the Skill had any version. The release changed it to remove the Skill and all of its versions together, so the refusal no longer guards a Skill that has versions. The return type changed from `SkillDeleteResponse` to `BetaDeletedSkill`.